After a board meeting, a general counsel at a manufacturing company has a new limit on what his team may settle without escalation. He wants the company's litigation tooling to reflect it and asks what his options are.

The Litigation Counsel Plugin (litigation-legal), part of Anthropic's claude-for-legal repository, keeps settings such as settlement authority in a practice profile, a file at `~/.claude/plugins/config/claude-for-legal/litigation-legal/CLAUDE.md`. There are three ways to update it.

First, he can re-run setup, the cold-start interview that writes the profile:

```
/litigation-legal:cold-start-interview
```

Second, he can open `CLAUDE.md` and edit it directly. Third, he can tell a skill, one of the plugin's workflows, to record the new position. All three routes change the same profile, which is meant to improve as the plugin is used rather than stay as first written.